**The filing deadline reference table and its caveat**

The filing deadline reference table in the entity-compliance skill, part of the corporate-legal plugin in Anthropic's claude-for-legal repository, comes with an explicit warning. According to the skill, the table is not legal advice and may not reflect current requirements. Its instruction is direct: "Confirm all deadlines before relying on them." The deadlines reflect publicly available requirements as of the skill's build date, and state requirements and due dates can change.